Three departments at a distributor are funding overlapping AI projects, and the chief financial officer wants to know who should decide which ones continue. Advantage Solutions, a North American retail solutions provider, also had AI work without a central owner before its 2026 Claude rollout.

According to Anthropic's case study, governance was the first of its two organizing decisions. Advantage stood up an AI office that reports into a CEO-sponsored steering committee of C-suite executives, and this group meets regularly to review the portfolio of AI work.

Chief AI Officer Bethany Miles explained the need: "We needed a central force that was actually thinking about where we were spending time and resources, in order to deploy that in the organization." She said the aim was to remove some truly redundant manual tasks and upskill teammates to spend more time on training and on the store floor.